**Worked example: loading a Claude API file into memory with C#**

An image-processing job needs the contents of a file from the Claude API and has no reason to write it to disk. The Anthropic C# SDK handles this with the same steps as a save to disk and a different destination.

The request follows the SDK's usual pattern: build an instance of a `Params` class and pass it to the matching client method. Most calls then return a deserialized C# class, the way `client.Messages.Create` turns a `MessageCreateParams` into a `Task<Message>`. `client.Files.Download` differs on the return side. It is a binary-response method, meant for content such as non-JSON data that shouldn't necessarily be parsed, and it hands back an `HttpResponse`.

```csharp
using System.IO;
using Anthropic;
using Anthropic.Models.Files;

AnthropicClient client = new();

FileDownloadParams parameters = new() { FileID = "file_011CNha8iCJcU1wXNR6q4V8w" };

using var response = await client.Files.Download(parameters);
using var contentStream = await response.ReadAsStream();
using var memory = new MemoryStream();
await contentStream.CopyToAsync(memory);
```

`FileDownloadParams` comes from the `Anthropic.Models.Files` namespace, and `FileID` identifies the file. `ReadAsStream()` exposes the body as a stream, and `CopyToAsync` writes it to any .NET `Stream`. The response and both streams are declared with `using`.

Should the job later need a copy on disk, only the last two lines change:

```csharp
var path = "/home/user/documents/report.pdf";
using var fileStream = File.Open(path, FileMode.Create);
await contentStream.CopyToAsync(fileStream);
```